**Our nightly job syncs members from our HR system into Claude Console through the Admin API. Its requests against admins always get rejected, so I've ignored them. Still safe?**

Don't count on those rejections any longer. Since January 7, 2027, the Admin API can manage admins in most Claude Console organizations. A request to remove an admin, or to change an admin's role, failed in the past and can now go through. Review exactly what your sync job sends for the people who are admins in your organization. For example, if it issues a removal or a role change for an admin and you relied on the failure to keep that person in place, the same request may now take effect.